**Reporting a batch where only some MCP calls worked**

"Successfully processed 8 of 10 items" is the kind of summary a Claude Code plugin command should give when a batch of MCP (Model Context Protocol) calls ends with mixed results. To produce it, the command counts successes apart from failures as it goes. The report also names each item that failed along with the reason, and it proposes either a retry or manual intervention. This recommendation is the "Partial Success" pattern from the tool-usage guide in the mcp-integration skill of Anthropic's plugin-dev toolkit.